**I flipped on Offline access. Where are my refresh tokens?**

*Linked billing app, customers linked months ago. The toggle is on now, but I still have no refresh token for any of them.*

Turning on **Offline access** on the app's **Permissions** tab is only the first of three steps in Linked billing (beta). A refresh token gets new access tokens without asking the customer again, and an already linked customer has to grant it.

Next, have each customer approve again, which means the same approval as their first link, with their existing user profile and no unlinking. Ask for these scopes:

```
billing:attribution offline_access
```

Finally, the code exchange returns a new connection ID. Replace the connection ID that you stored for that customer with the new one.